Two sisters compared notes after each had answered a round of research questions from Claude. One finished her session in December 2025, and the other finished hers in April 2026. The older sister forwarded the privacy terms she had read and assumed that they applied to both of them.

Both sessions ran on Anthropic Interviewer, Anthropic's research survey tool for the Claude Free, Pro and Max plans, and the completion date decides which description of data handling applies. The Anthropic Privacy Center article titled "Anthropic Interviewer sessions completed in December 2025" explains how Anthropic collects and uses responses from that month. Sessions completed after March 23, 2026 are covered by a separate article. The older sister's terms describe her own December interview, while the younger sister needs the article for the later sessions.